Counting starts at 1 for page numbers and at 0 for character positions and content block positions when Claude points into a source document. Which range you receive depends on what was cited: pages identify a spot in a PDF, characters identify one in plain text, and positions in your original content list identify one in a custom content document. These are the location formats of Claude API citations.